**`client.beta.environments.work`**

`work`, nested under `environments`, is the path of the Environment Work resource in the Python and TypeScript SDKs for Claude Managed Agents (beta). It serves self-hosted environments and has these client methods:

```
client.beta.environments.work.poller
client.beta.environments.work.stats
client.beta.environments.work.stop
```

These are separate from the methods on the parent resource, which create, retrieve, update, list, delete and archive environments.